**Attached folders in a project merge**

**Merge into existing** in Claude Desktop on third-party (3P) combines an imported duplicate project with the existing project of the same name, and it also carries over folders. Folders that you attached to the duplicate move to the existing project along with the chats and sessions. There is a condition on location: a folder moves under this rule only if it sits outside the **Projects** folder of your Claude files folder.